**Changing how Claude narrates its tool calls**

A product team may want the remarks that come ahead of a tool call to be briefer, more formal or focused on different details. In the Claude Messages API, with `tool_choice` set to `auto` on a model such as Claude Opus 5.6, those remarks appear in a `text` block before the `tool_use` block, as in "I'll help you check the current weather and time in San Francisco." Their wording and substance are shaped through prompting. Describe what is wanted in the system prompt, and supply samples as `<examples>` in the prompt.